**Assistant prefill: how the resent response is charged**

An assistant prefill puts Claude's cut-off response back into the next Claude API request as the final assistant message. Those resent tokens are charged a single time as input tokens, on top of their original charge as output, and they are not double-charged as output tokens. In the Claude Cookbook notebook of May 8, 2024, the resent response is 4096 tokens long. This applies to the legacy Claude Haiku 4.5, the only model that accepts the technique, while current models return a 400.